**"Already connected to a different organization" during Claude Tag setup**

"Already connected to a different organization" describes a rejection on the Claude Tag setup page. You paste the pairing code that `@Claude connect` gave you in Slack, and the console refuses it, saying the workspace is already connected to a different organization. A Slack workspace can pair with only one Claude organization at a time, and this one is paired elsewhere. If your company has more than one Claude organization, the existing pairing is often in a test or trial org.